One canned reply for everything: that's how a fitness-coaching app's automation handles follow-ups from Anthropic about flagged conversations. It uploads a findings file each time and pushes the team's deadline out to whatever date the follow-up mentions.

Both behaviors need fixing. In Enterprise Frontier Safeguards (beta) on Claude Platform, each follow-up is a Safety Notice, and its `kind.type` has three values:

- `response_requested`: answer by writing the response file for the Safety Case, Anthropic's request to investigate messages.
- `question`: answer by contacting your Anthropic account team.
- `warning`: the notice's `message` holds the text of the warning.

The date is `respond_by`, the time by which Anthropic asks for an answer, and it can be `null`. It adds nothing to the 7 calendar days for responding to a Safety Case, which count from the case's `created_at`.